**What the Claude Agent SDK is**

The Claude Agent SDK is a collection of tools from Anthropic that helps developers build agents on top of Claude Code, the company's agentic coding solution. Anthropic summarized its role in a September 29, 2025 article: "At its core, the SDK gives you the primitives to build agents for whatever workflow you're trying to automate." The SDK is therefore presented as a set of basic building pieces and is not tied to one type of agent.